The model decides which Bedrock offering can spread a Claude turn over several requests. For Claude Mythos 5, only Amazon Bedrock is listed. For Claude Fable 5.2 or Claude Mythos 5.2, only Amazon Bedrock (bedrock-runtime) is listed, and there the calls go through InvokeModel rather than Converse. Claude Opus 5.6 and Claude Sonnet 5.6 are on neither Bedrock list. These differences belong to the Resumable Messages beta, which resumes a paused response from a resumption token and is unavailable in AWS GovCloud.